When `hiring-review`, a skill in Anthropic's employment-legal plugin (claude-for-legal repository), has Claude research whether a restrictive covenant is enforceable, it lists points to note besides the covenant type. They are any salary or income threshold that conditions enforceability; any notice, consideration or garden-leave requirements; industry-specific carve-outs such as healthcare or broadcasting; duration and geographic-scope reasonableness tests; and the enforceability of choice-of-law and choice-of-forum terms for out-of-state covenants.